`search_codes` is the tool in Claude's ICD-10 connector that finds diagnosis or procedure codes. It accepts a description such as "myocardial infarction", an exact code, or a prefix that opens up a code family, such as "E11" for Type 2 diabetes codes or "0DT" for gastrointestinal resection procedures. By default, a description search returns only HIPAA-valid codes and leaves out category headers, the grouping codes that cannot be billed.